While reading through demo code late one evening, a freelance security tester named Tomás confirms a flaw that he can reproduce. His first instinct is to open a ticket on the repository's public tracker, but he pauses to check where the maintainers want such reports sent.

The code lives in the GitHub repository anthropics/claude-code-playground, and its security policy, SECURITY.md, gives the route. Anthropic's security program is managed on HackerOne, and the policy asks that any validated vulnerability be reported through the HackerOne submission form rather than in a public issue. The form is at this address:

https://hackerone.com/4f1f16ba-10d3-4d09-9ecc-c721aad90f24/embedded_submissions/new

The request concerns validated vulnerabilities, which fits Tomás's case because he has confirmed the flaw. He closes the draft ticket without posting it and writes up his finding in the HackerOne form.